**So a colleague told me the Attio integration for Claude has its own tools for emails, separate from the ones for calls and meetings. Did she get that right?**

She did. The Attio listing in the Claude marketplace shows three tools with emails in their names and three more for calls and meetings. The email tools are `get-email-content`, `search-emails-by-metadata` and `semantic-search-emails`, which makes one for fetching content and two for searching. For calls and meetings, the tools are `get-call-recording`, `search-call-recordings-by-metadata` and `search-meetings`. Of these six, only the email group includes a tool with "semantic" in its name.